**Avoiding an API version 400 from Claude Opus 4.6 in Rust**

A 400 error can come back when a request sends API version `2026-10-21` to a Claude model numbered 4.6 or lower on Amazon Bedrock (`bedrock-runtime`), because those models do not support that version there. The latest SDK version sends it by default. Rust code calling such a model, whether as `us.anthropic.claude-opus-4-6-v1` or `global.anthropic.claude-opus-4-6-v1`, has to name the Bedrock API version while building the client. The builder method for this is `.default_header`:

```rust
let client = bedrock::ClientBuilder::from_env()
    .region("us-west-2")
    // Required for models numbered 4.6 or lower
    .default_header("anthropic-version", "bedrock-2023-05-31")
    .build()?;
```